**Q: What format is the `data-consolidate` data quality report, and how are mismatches laid out?**

It is an HTML page in the house artifact style of the Claude for Manufacturing plugin, defined in `../../shared/artifact-style.md`. The page uses a freshness banner, stat tiles for rows in versus rows joined, a status pill for each mismatch class, and a proposal block for anything awaiting a yes. Mismatches are grouped by class, and each block is headed by the class's plain-language name with its number in brackets, as in "Format drift (class 2)". Each block shows its count, its example rows, and how many records would join if the fix were applied.